**I'm new to the Messages API and have a remote MCP server with a tool that returns images. What do I have to send so that Claude actually gets the image instead of a note about it?**

Send this value as your MCP beta header:

```
mcp-client-2026-11-21
```

It has to be your only MCP beta header, so don't send another MCP beta header alongside it. This turns on a beta that Anthropic's Claude changelog announced on December 18, 2026, for developers who connect to remote Model Context Protocol (MCP) servers directly from the Messages API. With the beta on, the MCP connector passes Claude the image whenever a tool on the remote MCP server returns one in its result.